**Q: Our OpenTelemetry collector gets data from local Code sessions in Claude Desktop. Will SSH remote sessions report too? On my test laptop the collector is at localhost.**

That `localhost` address is the one case that doesn't carry over. For an SSH remote session, Claude Desktop passes the OpenTelemetry export settings `otlpEndpoint`, `otlpProtocol`, `otlpHeaders`, `otlpResourceAttributes` and `otlpContentCapture` to the remote host, where Claude Code runs, unless the collector's address is `localhost` on the device. Your laptop setup therefore won't send those settings to the host, while a collector at another address will. Remote sessions use the same `service.name` as local Code sessions, so that value won't tell the two kinds apart.